**Lint rules for agent definitions kept in version control**

A platform team that stores its Claude Managed Agents (beta) definitions in a repository can check the custom tools, those with `"type": "custom"` that its own code executes, before deploying. The rules fall into two levels.

**Errors (the API answers 400)**

- *Reserved name.* Fail any new custom tool named with the prefix `mcp__` or `ant__`, or named identically to a built-in agent tool such as `read`, `glob` or `web_search`.
- *Inherited `ant__` tool.* Follow references as well as checking the session's own agent. A new session is refused when an agent in `predefined_agents` under `subagents`, or under `workflows`, has an existing tool with that prefix. A scanner for SDK code should match `predefinedAgents` in Java and PHP, and `PredefinedAgents`, `Subagents` and `Workflows` in C# and Go. Existing sessions aren't affected, so current traffic won't reveal the problem.

**Warnings (accepted, but selection suffers)**

- *Sibling verbs.* Flag families like `create_pr`, `review_pr` and `merge_pr`, and suggest one tool with an `action` parameter to cut selection ambiguity.
- *No resource prefix.* When an agent's tools cover several services or resources, flag bare names and suggest the form of `db_query` or `storage_read`.
- *Thin description.* Flag anything under three sentences, given the target of three to four.

**Left to a reviewer**

Counting sentences can't confirm content, so a person checks that each description answers four questions. What does the tool do? When should it be used, and when not? What does each parameter mean, and how does it change the behavior? Which caveats or limitations matter?